To produce a competitive landscape analysis for a client, six kinds of specialist agent (pricing, product, marketing, financial, social media and strategic intelligence) split up monitoring so that work isn't duplicated. Findings pass between them in real time; pricing agents, for instance, alert product agents to feature-price correlations. After the group checks its discoveries for contradictions and integrates its insights, a report agent writes the analysis. Anthropic's "Building Effective AI Agents" guide uses this hypothetical consulting firm scenario to illustrate collaborative multi-agent systems.